A developer at a travel booking firm, Tomás, has replaced several helper agents with skills in one main agent. He opens the main instructions expecting to hunt down every mention of the old helpers and wonders what is actually left to cut.

Step 5, Upkeep, in Anthropic's single-agent-loop-kit narrows the job. Folding means turning a subagent into a skill and tools in the main agent, and the rules and descriptions that named a folded subagent already came out with that fold and were scored with it. Shrinking the system prompt in the upkeep step therefore covers only what no single fold owned. Tomás should look for three things: ordering rules between agents that are gone, rules that contradict each other, and lines written for an older model.